**Self-test: defining tools for the tool runner in Python and TypeScript**

These questions concern the tool runner, the beta feature of Anthropic's SDKs that runs your tools during a conversation with Claude.

**1. Where does the JSON schema for this Python tool come from?**

```python
from anthropic import Anthropic, beta_tool


@beta_tool
def get_weather(location: str, unit: str = "fahrenheit") -> str:
    """Get the current weather in a given location.

    Args:
        location: The city and state, e.g. San Francisco, CA
        unit: Temperature unit, either 'celsius' or 'fahrenheit'
    """
    return "20°C, sunny"
```

*Answer:* The decorator derives it from the function's arguments and docstring. The developer supplies type hints, a summary line and the `Args:` descriptions, and writes no schema by hand.

**2. The application moves to the async client. Which two edits does the tool need?**

*Answer:* The decorator becomes `@beta_async_tool`, and `def get_weather` becomes `async def get_weather`.

**3. A user asks for the weather in Paris and for 15 + 27 in one message. Are two runners required?**

*Answer:* No. A single runner accepts `tools=[get_weather, calculate_sum]`, where `calculate_sum` is a second decorated function that adds two numbers. The runner executes each tool as Claude calls it.

**4. Name the fields that a TypeScript tool definition contains.**

*Answer:* They are `name`, `description`, `inputSchema` and `run`, passed as one object to either `betaZodTool()` or `betaTool()`.

**5. Which of those fields takes a different kind of value in the two helpers?**

*Answer:* `inputSchema`. `betaZodTool()` expects a Zod schema, and `betaTool()` expects a JSON Schema object with `type: "object"`, `properties` and `required`.